To keep Claude from attempting a Microsoft 365 connector tool after its Microsoft permission is revoked, pair the revoke with a change inside Claude. A tool that depends on the missing permission can fail, showing an error such as "Failed to call tool". Organizations on Team and Enterprise plans can prevent the attempt through the connector's tool limits, under **Organization settings > Connectors**, by choosing **Blocked** for that tool.